`/status client` runs the skill in `skills/status/` in its client-facing mode. It belongs to the legal-clinic plugin, Claude for Law School Clinics, in Anthropic's claude-for-legal GitHub repository, and it is the command for substantive client status updates. It took over that job from `plain-language-letters`, a skill that was deprecated after being split in two during the plugin's v2 rebuild.

```
/status client
```